A window-cleaning company pastes the morning forecast into its scheduling agent's prompt by hand. It already has a weather lookup in its backend and would like the agent to call it when needed.

Claude Managed Agents supports this with a custom tool, which your application executes. Declare it in the agent's `tools` array with `"type": "custom"`, a `name`, a `description`, an `input_schema` and, beside the schema, a `permission_policy` object:

```json
{
  "tools": [
    {
      "type": "custom",
      "name": "get_weather",
      "description": "Fetch current weather for a city.",
      "input_schema": {
        "type": "object",
        "properties": {
          "city": { "type": "string", "description": "City name" }
        },
        "required": ["city"]
      },
      "permission_policy": { "type": "auto" }
    }
  ]
}
```

The policy can be `always_allow` (the default), `always_ask` or `auto`. The session emits `agent.custom_tool_use`, and the backend checks `evaluated_permission`. It runs the lookup only on `allow`, or after approving an `ask` with `user.tool_confirmation`, and then sends `user.custom_tool_result`. A denied call is neither run nor answered.